**What does this 400 mean? I thought every Claude model could run without thinking.**

```text
"thinking.type.disabled" is not supported for this model. Use "thinking.type.adaptive" and to minimize thinking, set "output_config.effort" to "low".
```

Not every model can. This `invalid_request_error` from the Claude API tells you that the model you called always thinks. Trying `"between_tools"` will not get around it: such a model returns the same message with that name in place of `disabled`.

You have two ways forward. Keep the model, leave out the `thinking` parameter and lower the effort level, which the message suggests setting to `"low"` through `output_config.effort`. Or move to a model that can turn off thinking, such as Claude Haiku 5.5 or Claude Opus 5, which accept `{"type": "disabled"}` at `high` effort or lower.